The new treasurer of a housing co-op has been clicking through the budget workbook one cell at a time, copying formulas into a notebook to work out what each does. There is a Legend tab and a few notes, but most of the logic is unexplained.

Claude can do this reading for her. After she uploads the spreadsheet, Claude goes through its formulas and whatever documentation already exists, including the Legend tab and cell comments, and describes what it finds.

She can also ask Claude to annotate the file. It adds cell comments that explain the complex formulas, record the assumptions, and flag logic that was unclear. With file creation enabled in settings, she ends up with two things: an explanation, and a marked-up workbook to consult later.